**Four look-alike pairs in eval results**

The harness of a Claude API eval, meaning the code wrapped around the model call, fails mainly through conflation. An infra error, a truncated response, a broken tool or a retry delay lands in the same column as a true model result, and the model is credited or blamed for the plumbing. The pairs below are easy to merge by accident.

**Stopped or clipped.** A response that hit a limit can pass for one the model chose to end. Compare the longest prompt and the longest plausible correct answer with the configured context window and `max_tokens` to establish that no case will be cut short.

**Said "none" or said nothing.** In detection, classification and retrieval evals where "none" is valid, an asserted negative such as "no vulnerabilities found" is an answer. Empty, crashed, truncated or unparseable output is not. Under one label, a runner that errors on every input scores the same as one that looked carefully and found nothing.

**Refused or got it wrong.** A refusal is a graded outcome rather than an error, and it gets its own metric so that refusal-zeros and capability-zeros are never added together. A `schema_enforcement_failed` stop that the app does not recover from is handled the same way, and its partial output never passes.

**Could not or was not equipped.** A missing tool, a tight step budget, an early-give-up retry policy or a context-dropping template each mimics weak capability. Where practical, vary the scaffold with the model fixed, or the model with the scaffold fixed.